**A session refused because of a listed agent's tool**

A new Claude Managed Agents session can be rejected with a 400 error even when its own agent's tools are all fine. An agent in either `predefined_agents` list, under `subagents` or `workflows`, is enough to cause it. Agent updates return the same status until `tools` arrives without the offending name. The cause is a custom tool whose name begins with `ant__`, a reserved prefix. When enabling dynamic workflows (beta; `multiagent_20261001`, not offered on Amazon Bedrock) on such an agent, drop or rename the tool within that same update.